# Three states of a claude.ai chat, as the Compliance API reports them

For a Claude Enterprise organization, a claude.ai chat can be live, deleted by its user, or hard-deleted. The Compliance API treats each state differently, and an export job has to tell them apart.

**Live.** Chat, file and project content stays available for as long as the organization's retention policy allows. A live chat appears in the chat list with `deleted_at` set to `null`.

**Deleted by the user in claude.ai.** The deletion removes the message content, attached files, tool-generated files and artifacts along with the chat, apart from certain documented exceptions for content that remains after a delete. The record itself is still listed: `deleted_at` carries a value, `name` is empty, and the chat's messages come back without their content.

**Hard-deleted.** A chat reaches this state when it is deleted through the Compliance API itself or when the organization's retention window expires. It can no longer be retrieved.

An incremental export sees the second state directly. Such an export walks `GET /v1/compliance/apps/chats` organization-wide with `order_by=updated_at`, saves the `last_id` cursor from the final page, and sends it as `after_id` on the next run. Three events move an already exported chat ahead of that saved cursor: a new message, a move into or out of a project, and a deletion in claude.ai. Other edits, a rename for example, carry no guarantee of bringing the chat back.

Because the same chat can arrive on several runs, the job should write results idempotently, using the chat `id` as the key. When a returning chat has `deleted_at` populated, there is no content left to fetch, and the job should record a deletion instead of an update.